Scott Stevenson, CEO and co-founder of the legal AI company Spellbook, described contract work before large language models as entirely manual. Lawyers, he said in Anthropic's Spellbook case study, "would be reviewing 50-page contracts in Microsoft Word, reading every line to find issues and mistakes, manually editing, copying and pasting between agreements." Stevenson argued that "AI is really good at issue spotting, and humans are not very good at it." He also said that no one could have built Spellbook before large language models existed.